**How can I verify afterwards that each agent really saw the elapsed time?**

Read the run's log. In the Claude Cookbook's Python notebook "Multi-agent teams under latency pressure and budgets", the `run_agent` loop drives both the lead and the helpers. When `show_clock` is true, it stamps the team clock onto the newest user message right before every Messages API call, then records the same line:

```python
if show_clock:
    line = stamp_elapsed(messages, clock)
    log(hub, clock, name, f"[clock] {line}")
```

Alongside these `[clock]` entries you will find `[task]` entries, holding what each agent was asked, and `[report]` entries, marking a helper's final report going to the lead. Each entry has `seconds`, `agent` and `text` fields, and `run_team` returns the full log. A default run without pressure or a budget has no `[clock]` entries.